**Irregular timesheets go to the owner**

When a timecard shows a missed punch, a jump in overtime, a changed pay rate, someone hired or terminated partway through the period, or hours that do not match the schedule, the item is brought to the business owner and never fixed silently. Bookkeeping follows only once the owner has run payroll: the journal is posted to the ledger or handed to the bookkeeper. These rules belong to payroll-prep, a skill in the small-business plugin from Anthropic.